**Missing trace headers on Claude requests: check the propagator (TypeScript)**

*My `TracerProvider` from `@opentelemetry/sdk-trace` is registered, yet I see no `traceparent` header going out from the Anthropic SDK. What did I skip?*

Most likely the propagator, the OpenTelemetry component that writes trace context into request headers. Constructing a `TracerProvider` doesn't register one, and the Anthropic TypeScript SDK relies on whichever propagator you set with `propagation.setGlobalPropagator(...)` to send `traceparent` and `baggage`. Combine the two W3C propagators in a composite:

```typescript
import { propagation } from "@opentelemetry/api";
import {
  CompositePropagator,
  W3CBaggagePropagator,
  W3CTraceContextPropagator,
} from "@opentelemetry/core";

propagation.setGlobalPropagator(
  new CompositePropagator({
    propagators: [new W3CTraceContextPropagator(), new W3CBaggagePropagator()],
  }),
);
```